**Audience string for Claude API JWT-SVIDs, and everywhere it has to go?**

The value is always `https://api.anthropic.com`. A JWT-SVID is a SPIFFE identity issued as a signed JWT, and the SPIFFE Workload API makes the caller name the audience (`aud`) at fetch time. For Anthropic's Workload Identity Federation, use that same string in three places:

- `jwt_audience` in spiffe-helper's configuration
- the Workload API `FetchJWTSVID` call
- the `audience` matcher of your Anthropic federation rule

The first two set the audience requested for the token, and the third is the rule's matcher on Anthropic's side. The value doesn't change with your trust domain, workload or SPIFFE vendor.